The self-hosted Agent Proxy (public beta) adds saved credentials to requests from self-hosted Claude Code sessions, and those sessions can use whatever a saved credential reaches. For GitHub, save a token that has no admin rights. A fine-grained token or a GitHub App token should be saved without administration permissions. If you save a classic GitHub token, it should come from a bot account that isn't a repository, organization, or site admin.